**Host and path for the Compliance API Activity Feed on Claude Platform on AWS?**

Send a `GET` request over HTTPS with these parts:

```
Host:   aws-external-anthropic.{region}.api.aws
Path:   /v1/compliance/activities
Header: anthropic-version: 2023-06-01
```

Replace `{region}` with the region of one of your workspaces. On Claude Platform on AWS the request is signed with your AWS credentials, not authenticated with a Compliance API key, and your IAM principal needs the `aws-external-anthropic:ListComplianceActivities` action. The feed includes `anthropic_access` events, which are the Access Transparency records created when someone at Anthropic views your data.